When a subagent is writing in a multiagent Claude Managed Agents session, its partial text never reaches the session-level stream, `GET /v1/sessions/{id}/events/stream`, even if that connection opted into live previews of text during generation. A connection previews just the thread it reads, and for the session-level stream that is the primary thread. To follow the subagent, a client finds the thread with `GET /v1/sessions/{sid}/threads` and opens the child's own stream with `event_deltas[]` set. That endpoint, which requires the managed-agents beta header, is `GET /v1/sessions/{sid}/threads/{tid}/stream`.